**`Authorization` as the header a gateway must handle**

`Authorization` carries the Claude API key, in the form `Bearer <key>`, once an integration runs the Anthropic SDKs or `ant` CLI for API version `2026-10-21`. A proxy or gateway that reads or sets `X-Api-Key` has to be switched to `Authorization`. When that isn't possible, the alternative is to make the client send the key in `X-Api-Key` itself. The same review applies inside your program: middleware, log filters and test stubs that read `X-Api-Key` need changing too.